**Questions about inputs and filters in tres-asc845-swap-reprice-skill**

The tres-asc845-swap-reprice-skill, from the TRES Finance plugin for Claude Code, reprices swap legs under ASC 845 so that clearing accounts net to zero.

*How does it reach TRES Finance?* It needs the TRES Finance MCP connector and sends all GraphQL through the `execute` tool on the `user-tres-finance` server.

*Does the casing of variable names matter?* Yes. Variable keys and nested input fields must use camelCase, so a start date is `timestamp_Gte` and not `timestamp_gte`.

*What must the user supply?* The target ERP account (the clearing account to zero out), a scope given as a `timestamp_Gte` / `timestamp_Lte` date range or as transaction hashes, and approval before any mutation. The skill also asks about optional activity tags, currency (USD by default) and dry-run (preview only) versus execute mode.

*How do activity tags reach the query?* They are passed as `tx_Classification_Activity_In`, for example `["STAKING LOCKUP", "SWAP"]`. Without tags, every activity is included. Transactions with `classification: null` drop out under this filter, which is why the skill uses it only when explicitly asked.

*How does the script filter?* `orchestrate_reprice.py` runs from the skill's `scripts/` directory and takes care of MCP response shapes, account filtering, the preview and the mutation JSON:

```bash
python3 orchestrate_reprice.py \
  --input /path/to/swap_reprice_input.json \
  --account-name "Swaps Clearing Account" \
  --activity-tags SWAP "STAKING LOCKUP" \
  --output /path/to/reprice_plan.json \
  --mutations-output /path/to/reprice_mutations.json
```

The `--activity-tags` line belongs there only when activity filters were requested. Filtering by ERP account number uses `--account-value` instead of `--account-name`.